**A replay that needs neither long answers nor tool calls**

Testing whether earlier reasoning survives on Claude Sonnet 5.5 requires almost no model output: the Claude API decides whether replayed thinking blocks match their conversation before generating a single token. Tool calls add nothing to that verdict either, and server-side ones such as web search would run again. A replay therefore benefits from a tiny output limit and from tools that cannot be called. The Python probe `drop_block_probe.py` provides both, with a default `max_tokens` cap of 16 and `tool_choice` set to `none` wherever a request declares tools.